The pypdf split example in the research-agent `pdf` skill (anthropics/claude-agent-sdk-demos) produces one file per page. It loops over `enumerate(reader.pages)`, creates a new `PdfWriter()` inside the loop, adds only the current page, and writes it out under a name built from the index, `page_{i+1}.pdf`, so the first file is `page_1.pdf`.

```python
reader = PdfReader("input.pdf")
for i, page in enumerate(reader.pages):
    writer = PdfWriter()
    writer.add_page(page)
    with open(f"page_{i+1}.pdf", "wb") as output:
        writer.write(output)
```